**I ran /terminal-setup in Claude Code inside Zed and it said my keymap was left unchanged. Is something broken now, and how do I finish the setup?**

Nothing in your keymap was touched. When Claude Code's `/terminal-setup` command runs in Zed and can't finish updating Zed's `keymap.json`, it leaves that file exactly as it found it. The message it prints gives you two things: the path to your keymap, and a keybinding block that you can add yourself. Open `keymap.json` at the path shown, then paste the block from the message into the file's top-level array. The first line of the message tells you why the automatic update failed, such as a file that couldn't be read or couldn't be backed up.